**Q: We want an allowlist: our Claude Managed Agents coordinator should use agents we built and nothing else. Any gotchas?**

Set `inline_agents` to `{"type": "disabled"}`. Inline agents are unsaved agents defined on the spot, and they're on by default. The switch exists separately under `subagents` and under `workflows`, so a complete allowlist disables both; you can also disable just one.

The first gotcha is that any setting with inline agents off must have at least one entry in its own `predefined_agents` list. An empty list fails the request with a 400 error. The second concerns updates: the server validates the settings as they stand after the update, so emptying a list while inline agents remain disabled fails too. These options belong to the `multiagent_20261001` type in the Managed Agents beta, which Amazon Bedrock doesn't offer.